**Claude Code keybinding changes for readline users**

Readline's forward-char key, `Ctrl+F`, used to be shadowed in Claude Code because it stopped all background agents. The March 25, 2026 release, version 2.1.83, ended that conflict by moving the stop action to `Ctrl+X Ctrl+K`. Opening the external editor gained a second route too: next to `Ctrl+G`, which kept working, users got the readline-native `Ctrl+X Ctrl+E`. For people who wanted different keys, `~/.claude/keybindings.json` started accepting new bindings for `chat:killAgents` and `chat:fastMode`.